After a week of interviews, a freelance journalist has a messy page of half-formed thoughts, a rough outline and a document of notes. He would like to see it all arranged visually without placing every branch by hand.

The MindMeister plugin in the Claude marketplace offers two routes through the MindMeister MCP server, which connects a MindMeister workspace to an AI assistant. Both require that the assistant has been authorized. The first route is building a mind map from a prompt: the assistant turns a topic, an outline or a brain dump into a structured visual map. His page of loose thoughts fits here. The second route is converting documents and notes into maps: he uploads a file or pastes an outline and gets, in MindMeister's words, "a clean, organized structure." His notes document and his outline suit this second route.